A cloud workload that calls the Claude API directly can use its platform identity instead of a static API key. On Google Cloud, the metadata server issues Google-signed identity tokens. AWS offers STS web identity tokens or projected service-account tokens on EKS. With Microsoft Entra ID, the options are Managed Identity via IMDS (the Azure Instance Metadata Service) and Entra Workload ID on AKS. Exchanging these tokens for short-lived Anthropic access tokens is the job of Workload Identity Federation.